Claude Cowork's market size estimates should be triangulated, which here means cross-checking the bottom-up calculations against analyst reports. The division of labor in a Cowork market sizing task is that Claude surfaces the data and the user decides what it means. Interpretation of the figures in the presentation and workbook therefore stays with the person who requested them.